**Why a listed subagent is missing from a workflow**

A developer using Claude Managed Agents (beta) might list a reviewer agent for delegation and expect dynamic workflows to pick it up too. They won't, because delegation and workflows read separate lists, each empty until you fill it. To make a saved agent available in both ways, enter it twice: in `subagents.predefined_agents` for direct delegation and in `workflows.predefined_agents` for workflow runs. This applies to `multiagent` blocks of type `multiagent_20261001`, a type Amazon Bedrock does not accept.